**Roster names have to be unique in Claude Managed Agents, so am I stuck with "Reviewer 1", "Reviewer 2" and "Reviewer 3" for parallel code reviews?**

One reviewer agent is enough. In a multiagent session (beta), a rostered agent can be spawned many times, each time in its own thread with a separate conversation. Put the reviewer's ID in the lead's `subagents.predefined_agents` once, and the lead can send the same brief to several threads and collect independent reviews of one change.

The lead picks whom to spawn from each roster entry's name and description, so advertise this use there. A reviewer's `description` can end with "Spawn several on the same change for independent reviews." The lead's `system` prompt can set the number, such as three in parallel, and tell it to merge and de-duplicate the findings.